The Canva Connect API reference in the canva-creator skill, part of Anthropic's small-business plugin, sets out which Canva tier supports which feature:

| Feature | Free | Pro | Teams | Enterprise |
|---|---|---|---|---|
| Create designs | yes | yes | yes | yes |
| List own designs | yes | yes | yes | yes |
| Asset upload (user) | no | yes | yes | yes |
| Brand templates (read) | no | no | no | yes |
| Autofill brand templates | no | no | no | yes |
| Asset upload (brand kit) | no | no | no | yes |

By this account, Free is the only tier without user asset upload.